A student named Alice built a small forecasting tool as a Model Context Protocol (MCP) server and plans to prove who she is with her GitHub account. She is unsure what to put in the name field of `server.json`, and her first draft says only `weather-server`.

On the official MCP Registry, which is currently in preview, the authentication method fixes the namespace of the name. With GitHub-based authentication, the name in `server.json` must have the form `io.github.username/*` or `io.github.orgname/*`. For the username `alice`, a valid name is:

```text
io.github.alice/weather-server
```

If she later publishes for a GitHub organization, the organization's name takes the place of her username after `io.github.`. That namespace is granted only to Owners of the organization.